When a vendor sends a non-disclosure agreement (NDA) to the cybersecurity company Cyera, the first pass compares it with Cyera's own positions to see whether terms overstep or run too weak. Response bullets are drafted, and review and sending stay with a lawyer. That first pass is done by a Claude Cowork plugin that Cyera's legal team launched on day one with 20 playbooks, as Anthropic's Cyera case study describes.